A sales enablement manager asks a developer to save a copy of each pitch page exactly as colleagues see it. The developer's first attempt picks the newest draft, and one author objects that readers are still shown an earlier one.

The field he needs is `published_version_id` in the results of `GET /v1/compliance/apps/code/artifacts` in the Claude Compliance API. It identifies the version that a non-owner viewer would render: the one the owner pinned for non-owner readers if a pin exists, and otherwise the owner's latest.

A value in this field does not prove that anyone else can see the Artifact. When `read_mode`, the field that says who can view it, is `owner`, no non-owner renders any version, and the field still reports what would be served if `read_mode` were widened. For a Claude Doc or a Claude Sheet it is null.